A legal operations manager once assumed a tool could reach her team's shared folders because they appeared in a settings file, and she found out later that the link had never worked. She wants setup to tell her the truth this time.

The cold-start-interview skill in the ai-governance-legal plugin (Anthropic's claude-for-legal repository) separates two states. A connector listed in `.mcp.json` is *available*; one that actually responds is *connected*. The skill says confusing them destroys trust, so it tells Claude to report:

- ✓ only after a successful test, such as a simple MCP list or search call;
- ⚪ "configured but not verified", with a one-line how-to, when there is no way to probe;
- ✗ "not found", with the manual fallback and how to connect.

Configuration alone never earns a ✓.